**The `PluginMarketplaces` service in the Anthropic Go SDK (beta)**

`client.Beta.Organization.PluginMarketplaces` is the beta service in the Anthropic Go SDK for an organization's plugin marketplaces. It has five methods: `Get`, `Update`, `List`, `ValidateArchive` and `ValidateRepository`. All five send requests under /v1/organizations/plugin_marketplaces. The service lacks `New` and `Delete`, which distinguishes it from the neighboring `client.Beta.Organization.Plugins` service, where both exist.

```go
client.Beta.Organization.PluginMarketplaces.Get
client.Beta.Organization.PluginMarketplaces.Update
client.Beta.Organization.PluginMarketplaces.List
client.Beta.Organization.PluginMarketplaces.ValidateArchive
client.Beta.Organization.PluginMarketplaces.ValidateRepository
```